**Keeping stored skill files from being altered**

Skill content fetched from an MCP server and saved to disk could be changed after it was checked. A host has two accepted ways to guard against this. It can recheck the stored bytes each time they are accessed, or it can keep the files immutable and block changes by the model, the model's tools and other users. One of the two is mandatory for disk caches in the MCP Skills extension, which otherwise encourages hosts to cache verified content as it is needed.